A QA engineer asks Claude Code to hand a test audit to a subagent, and he wants Claude to hold off until that work comes back. He has tried adding "wait for it" to his prompts, and would rather settle the matter in configuration.

The control is `CLAUDE_CODE_FORK_SUBAGENT`, which governs fork mode. Fork mode is on by default and lets Claude start forks on its own. Setting the variable to `0` turns fork mode off, and letting Claude wait for a subagent is one reason to do so. In Windows CMD:

```batch
set CLAUDE_CODE_FORK_SUBAGENT=0
claude
```

That lasts for the current terminal session. To apply it to every session, he runs `setx CLAUDE_CODE_FORK_SUBAGENT "0"` and opens a new terminal.